Because no record is kept of when the previous run took place, a scheduled check of account and champion changes has to be told what period to cover. A task that runs every Monday morning, for instance, should say "since last Monday" or "the last 7 days" in its prompt, so the period fits the run frequency. Seven days is the default when the seller supplies no start date, and the period used appears in the report heading. These rules come from the `watchlist` skill of the Common Room plugin in anthropics/knowledge-work-plugins.